**Why not just use base64 for everything?**

*We run an app where lawyers ask Claude about contracts. Each one is a private 80-page PDF on our server, and people ask many questions about the same contract. Base64 already works, so is there a reason to change?*

There is one: base64 puts the whole file in every Claude API request, so all 80 pages are sent again in each request about that contract. A file that is large or reused and has no public URL is better uploaded once with the Files API, which stores it and returns a file ID, a short string that names the stored file. Your contracts meet all of those conditions. Upload each one once, then send its file ID in the `source` of the document block, the content block that carries a PDF.